**Confirming the project that Claude Code is using**

An answer from Claude Code after setup on Claude Models on Google Cloud (Google managed) shows that it reaches Claude through Google Cloud, but you still need to check that it uses the project you meant. Four lines settle it: API provider (which should show Google Vertex AI), GCP project (the project ID), Default region (the region) and Model (the resolved model). All four appear when you run `/status` inside Claude Code.